**Q: Claude in Chrome won't work on my work laptop. How can I tell whether it's my setup or something my company turned off?**

Run the diagnostic command from your shell:

```bash
claude doctor
```

Claude Code 2.1.353 (December 18, 2026) added a Claude in Chrome section to `claude doctor`. It shows when your organization's policy disables Claude in Chrome, and it names the policy key responsible. If the output reports that, the cause is the policy, and you have the exact key to mention when you ask your admin about it. You need Claude Code 2.1.353 or later to get this part of the output.